A project plan at a camping-gear manufacturer lists two separate sign-up tasks for its product-manual assistant. One is for switching off review by Anthropic's staff, and the other is for using company storage with in-house reviewers.

One task is enough. Eligible enterprise organizations on Claude Platform get both capabilities by accepting the terms on the Programs page in the Claude Console (platform.claude.com/settings/programs):

- **Enterprise Data Controls** allows turning off Anthropic Human Review, the Anthropic team's review of automated safety findings, on Anthropic-managed storage.
- **Enterprise Frontier Safeguards (EFS)** allows bringing your own storage and doing your own review.

Enterprise Data Controls is in beta. It is available under the organization's agreement with Anthropic, such as the Internal use only terms, the Commercial Terms of Service, and the Service Specific Terms. The manufacturer should read what getting access changes before accepting.